**Overriding a Claude Code setting for yourself in one project**

Sometimes a Claude Code setting should change for one person in one project, or you want to try a setting out before teammates receive it. The project local file, `.claude/settings.local.json`, exists for both cases. If the project's committed `.claude/settings.json` sets `"model": "claude-sonnet-5"` and you want Opus, put this in your local file:

```json
{
  "model": "claude-opus-5-5"
}
```

Claude Code applies the local file over the committed one, so only your sessions in that project change.